**Q: We pushed our first MDM profile to laptops where Claude Desktop was already open. We have `relaunchEnforcementHours` set, but nobody got the waiting period. Is that a bug?**

It matches a change in Claude Desktop v3.1623.0 (2026-10-20). In that release, `relaunchEnforcementHours` had no waiting period when all of these conditions held:

- the device-management (MDM) profile set more than the app-behavior keys;
- the profile was applying for the first time to an app that had started without a profile;
- the app would run on that profile after restarting.

A first rollout to laptops where Claude Desktop had been launched unmanaged fits this case, provided your profile goes beyond the app-behavior keys and is the one the app uses after the restart.